The HIPAA status of Agent Skills on Claude Platform is Not eligible. Agent Skills are reusable, filesystem-based resources that give Claude domain-specific workflows, context and best practices. The status applies in two places: the `/v1/skills` endpoint, and any call to `/v1/messages` that uses `skills`. Zero data retention (ZDR) is marked the same way for this feature, and Skill data is retained according to Anthropic's standard policy.